`ant auth login --scope org:admin` is one of two ways to obtain the OAuth access token that the Claude API's beta Get Federation Issuer endpoint requires:

```bash
ant auth login --scope org:admin
```

The other way is a workload identity federation (WIF) rule. With either route, the token must have the `org:admin` scope to call `GET /v1/organizations/federation_issuers/{federation_issuer_id}`, which retrieves a registered external OIDC identity provider. Admin API keys are not an accepted credential for this call.